Wen has spent months improving Model Context Protocol (MCP) tutorials and answering questions on Discord. She would like a formal role but has been waiting quietly for someone to notice, worried that putting herself forward would look pushy.

She does not have to wait. SEP-2148, the MCP Contributor Ladder (a Specification Enhancement Proposal created 2026-01-15, Final status), offers two routes to advancement: contributors may self-nominate once they believe they meet the requirements, or a sponsor who has observed their work may nominate them. The two are equally valid, and self-nomination is encouraged and preferred because it shows initiative and awareness of one's own contribution scope. One condition remains. A self-nominee must still secure the sponsorship that the role requires, so Wen needs to find her sponsors, and they confirm their support in the nomination issue.